`mcp__<category>__<tool>` is the pattern for full tool names in the breakouts of Anthropic's Python Agent SDK workshop (`anthropics/agent-sdk-workshop`). The name has three parts joined by double underscores: the prefix `mcp`, the tool category (a group of tools enabled through `TOOL_CATEGORIES` in `config.py`), and the tool's short name. The `lookup_customer` tool belongs to the `support` category, which gives it this full name:

```
mcp__support__lookup_customer
```